Referencing a vault at session creation is the last move in letting a Claude Managed Agents agent authenticate to an MCP server as itself, and it looks the same as for any vault. Four moves come earlier. The vault is created, in Python with `vault = client.beta.vaults.create(display_name="Service accounts")`. A `wag` credential goes into it. The response supplies an `issuer` URL to copy, and that URL gets registered with the MCP server's authorization server. This sequence sets up workload authorization grants (WAG), which are in beta by request on the Claude API.